**Skills and commands named like MCP prompts**

A skill or command may have a name that resembles an MCP (Model Context Protocol) prompt's name. If it also comes from a folder added to Claude Code, the way it runs changed on January 6, 2027 with version 2.1.361. The folder is placed in front of the name, giving the form `<folder>:<name>`.